# Questions and Answers on Moving AI Agents from Pilot to Production

**Who said 2026 would be the turning point?**
Anthropic's 2026 State of AI Agents report did, in "Outlooks and perspectives" (Chapter 06). It said leading services providers see 2026 as the year AI agents go from pilots to production systems, and it presented views from Accenture, Boston Consulting Group (BCG) and Deloitte.

**Is there usage data behind that view?**
The chapter pointed to Anthropic's 2025 Economic Index, which studied over 3.5 million anonymized Claude conversations to understand AI use across industries. According to the Index, enterprises were leaving experimentation behind for systematic deployment, and usage clustered where AI capabilities are strongest and organizational barriers are lowest.

**Why isn't a language model enough by itself?**
Accenture's answer was that standalone language models have trouble with complex tasks because they lack external context and can't act independently. Combining them with conversational interfaces, which accept natural dialogue rather than rigid commands, opens up capabilities like coding through dialogue.

**What has to change inside the organization?**
BCG said several things must change at the same time. Two of them concern people and oversight: workers at all levels will need to reskill so they can collaborate with agents, and quality controls and managerial systems have to evolve to deal with non-human work product.

**Does the way a company frames the effort affect results?**
Accenture argued that it does. "Companies treating this as a technology implementation challenge will see incremental gains," its statement read. Companies that recognize it as a reinvention imperative, Accenture said, will create compounding advantages that become impossible to replicate.